Deel's plugin for Claude is presented in its Claude marketplace listing as suited to small and large teams alike: "Whether you're managing a team of 5 or 5,000, Deel brings your people data and workflows directly into Claude." The listing also states what users gain from this, saying that they can ask questions, get instant answers and make decisions faster, securely. These are the listing's own claims about the plugin.